**Opened Excel on my Windows laptop after an Office update and my old Claude conversations are gone. The skills I uploaded vanished too. Did I break something?**

What you describe matches a known issue. After the September and October 2026 Microsoft 365 updates on Windows, some users found their chat history and their uploaded skills missing from the Claude add-in, which is the add-in behind Claude for Excel. It affects some users, not everyone, and the report concerns Windows. Anthropic is working with Microsoft to solve the problem, and for the meantime it has published guidance on what affected users and their IT teams can do.